**Q: PowerPoint export from Claude Desktop for Claude for Government: possible? And where's the button? I don't see it.**

Yes for slide decks, no for designs. A deck made with Design and Slides (beta) exports as a web page (HTML), a PDF, or a PowerPoint file. A design, such as a poster or mockup, exports as a web page (HTML) or a PDF.

To export, open the design or deck and click **Export**. If you're on a Claude Desktop version earlier than 19.9903.0, click its title first, which may be why you aren't seeing the button. Exporting requires a mouse or another pointing device.